**Writing and changing Descope authorization schemas**

Adding types, relations, permissions or conditions to a Descope FGA (fine-grained authorization) schema is a request that one Claude skill is designed for, along with creating a schema from scratch or modifying one that exists. The work uses the ReBAC/ABAC DSL, a domain-specific language for relationship-based and attribute-based access control, and spans authoring, editing and applying the schema. The Descope plugin in the Claude marketplace names this skill `descope-fga-schema`.